# Comparison: Extension Points Added in Claude Code 2.1.9, 2.1.10 and 2.1.19

Claude Code added several features in these releases for people who automate or integrate it. They differ in where they apply and in the condition that activates them.

| Feature | Version | Applies to | What it does |
|---|---|---|---|
| `additionalContext` | 2.1.9 | `PreToolUse` hooks | The hook can return it to the model |
| `${CLAUDE_SESSION_ID}` | 2.1.9 | Skills | String substitution for the current session ID |
| `plansDirectory` | 2.1.9 | Settings | Customizes where plan files are stored |
| Session URL attribution | 2.1.9 | Commits and PRs | Added when they are created from web sessions |
| `Setup` | 2.1.10 | Hook events | Serves repository setup and maintenance operations |
| `SDKUserMessageReplay` events for `queued_command` | 2.1.19 | SDK | Replay `queued_command` attachment messages |

The two hook changes are different in kind. `Setup` was a new event, triggered from the command line with `--init`, `--init-only` or `--maintenance`. The `PreToolUse` change added a return value, `additionalContext`, through which the hook passes information to the model.

Two features concern session identity, for different readers. A skill obtains the ID of the current session through `${CLAUDE_SESSION_ID}`. A person reading a commit or pull request sees a session URL, provided that the work was created from a web session.

The SDK replay also has a condition. Messages of the `queued_command` attachment kind are replayed as `SDKUserMessageReplay` events when `replayUserMessages` is enabled.